Completing complex work involves Claude coordinating multiple tool calls and sub-agents, the specialized agents that each handle a specific task end-to-end. That coordination is how Anthropic accounts for the higher capacity consumed by agentic tasks in Claude Cowork compared with regular chat. A person who hands multi-step jobs to Cowork will use up plan limits more quickly than one who only chats.